**Clickable link in a Claude Code mod pane?**

Use the `Link` element, one of the elements a Claude Code mod builds its interface from. It takes the address in `href` and the visible name in `label`:

```javascript
Link({ href: 'https://code.claude.com/docs', label: 'Claude Code docs' })
```

`Link` draws the label and then the URL. In the terminal, the URL is written out as text after the label, so this example produces one line that reads "Claude Code docs" followed by the address in gray. Clicking is not something the mod can promise: whether a click opens the URL depends on the user's terminal. The address stays visible on the line either way.